Each Monday, an engineer at a craft brewery's distribution arm starts an agent by hand to compile a restocking summary. The company uses Claude Managed Agents through Claude Platform on AWS, and an earlier design note says that timed runs were not offered there, so the chore stayed manual.

That note needs revisiting. Scheduled deployments, the Claude Managed Agents feature for running an agent on a schedule, became available on Claude Platform on AWS on October 14, 2026. The engineer can set up the restocking summary as a scheduled deployment on the platform the company already uses, without moving the agent elsewhere or building a separate timer to launch it.